`/reload-plugins`, the Claude Code command for applying pending plugin changes without a restart, works in sessions that have no interactive terminal on Claude Code v2.1.260 or later. The desktop app, the Agent SDK, and non-interactive mode with `-p` are examples. There it must be typed into the session directly, and it has one limit: plugin MCP servers are neither connected nor disconnected by the reload. Those server changes wait for the next session.